"The more self-sufficient a team is or an individual is, the faster they can move" is something DoorDash has generally found to be true, and it is the philosophy the company pushes when encouraging people to be more AI forward. One illustration is design polish: an engineer gets the feature workable, then a designer coding directly makes it pixel perfect without help, work that once took much of an engineer's time. Co-founder Andy Fang explained this in an Office Hours interview with Boris Cherny.